# Troubleshooting: creating a federation rule did not return 200

**Symptom.** A call to the Claude API's Create Federation Rule endpoint, `POST /v1/organizations/federation_rules`, fails instead of returning the new rule. A federation rule is the authorization rule that lets an external OIDC identity exchange a verified JWT for an Anthropic OAuth access token.

**Read the response body first.** Codes specific to this endpoint are delivered as the value of `error.details.error_code`. The one listed for it is `sandbox_egress_restricted`, which arrives with HTTP status 403. Because the endpoint can also return the Claude API's general HTTP errors, look at that field before concluding that a 403 is this particular error.

**Check the credential.** The value after `Bearer` has to be an OAuth access token carrying the `org:admin` scope. An Admin API key is refused, whatever the shell variable holding it is called. The command `ant auth login --scope org:admin` is one source of a valid token, and a workload identity federation rule is the other.

**Check the address and headers.** A curl call posts JSON to `https://api.anthropic.com/v1/organizations/federation_rules` with these headers:

```
Content-Type: application/json
anthropic-version: 2026-10-21
Authorization: Bearer <token>
```

**Check the body.** These mistakes have stated outcomes:

- An issuer or target service account that does not exist in the same organization produces 400.
- A constant-true `match.condition`, such as `true`, produces 400.
- Any non-empty `attributes` value produces 400, since the field is not yet supported.
- A `name` already used in the organization produces 409.

**Check the scope being granted.** An OAuth token can manage rules whose `oauth_scope` is `workspace:developer` or `workspace:inference`. Other scopes may need a Console session.